Marta, an office manager at a catering company, keeps supplier agreements in Google Drive. Each time she wants Claude to look at one, she opens the document, selects all of the text and pastes it into the chat as one long message.

Claude's Google Drive integration lets her pick the file itself from inside the chat. The steps are:

1. Enable the Google Drive integration.
2. Click the (+) button in the chat bar to browse through the Drive files.
3. Select the contract that needs redlining, meaning the one to be marked up with proposed edits.

The integration has to be enabled first, and the browsing through (+) follows. Once the contract is selected, Marta adds her business context and her worries about the agreement to the prompt, so Claude can identify what matters most for her company.